An IT administrator at a publishing house, Keiko, wants to see which permission sets each team's access group holds in the Anthropic organization, and she hopes to change those assignments from Terraform too.

The first half is covered by the `anthropic_beta_rbac_groups` data source in the Anthropic Terraform provider, which is in public beta. It reads RBAC (role-based access control) Groups into its `items` list, and each entry has `role_ids`, a List of String containing the RBAC Role IDs attached to that group.

The second half is not available there. Role attachment is managed in the admin settings and is read-only on this API. To give a group a different role, Keiko makes the change in the admin settings; Terraform can then read the attached IDs through `role_ids`.